A production director reads ticket numbers in the morning report and assumes they reflect what the repair crew logged an hour ago, when they came from last night's file export. The downtime record contract in Anthropic's claude-for-manufacturing plugin is written to prevent that mistake. When no CMMS connector, the live link to the maintenance system, is in place, the record's fields stay the same and are filled from exported history. The one thing that must change is disclosure. The record is still export-sourced, and the freshness banner of the consuming skill, `daily-production-report`, names it as such, so that nobody reads a nightly export as this morning's tickets.